Anthropic's guide "Building Effective AI Agents" recommends multi-agent architectures, which coordinate several specialized agents, in three cases. The first is open-ended problems whose steps are hard to predict and that need flexibility to pivot or explore tangential connections. The second is specialized expertise that would overwhelm a generalist agent; the guide cites research showing single agents fall off sharply with two or more distractor domains. The third is broad queries pursuing multiple independent directions simultaneously, where parallel processing provides substantial performance gains. It calls these systems particularly effective for complex research, multidisciplinary analysis and sustained autonomous operation across diverse knowledge domains.